**OpenTelemetry tracing in Anthropic.Aws 0.6.0**

Anthropic.Aws 0.6.0, released on 2026-10-14, added native support for OpenTelemetry tracing to the client. Anthropic.Aws is the AWS package of the Anthropic C# SDK. With this feature, the SDK produces its own spans, the units of work recorded in a trace. An application receives them by adding the `com.anthropic.sdk.csharp*` tracing source to its tracer provider, and it can turn tracing off with a client setting or an environment variable.